"Listing our users worked, so why does listing servers fail?" asks Mei, a cloud administrator. She gave Claude access to `iam.amazonaws.com` through a Claude Tag custom connector with the **AWS SigV4** credential type, then added `ec2.amazonaws.com` in the same style. The EC2 requests never reach AWS.

The cause is the missing region. Agent Proxy, which signs each outbound request with the stored credential, takes the signing region from the hostname. It accepts hosts with no region only for S3 and for a fixed set of services that includes IAM, STS, Route 53, CloudFront and Organizations, for example `iam.amazonaws.com` or `sts.amazonaws.com`. It can't sign a request to a region-less hostname for any other service, and `ec2.amazonaws.com` is one such hostname.

For EC2, Mei should list a host in the `service.region.amazonaws.com` form under **Allowed websites** and have requests go to that regional host.